Claude Opus 5.6 (`claude-opus-5-6`) is the latest model in the Opus line, and Claude Fable 5.2 (`claude-fable-5-2`) is the latest model in the Fable line. Each has its own "What's new" page on Claude Platform that documents breaking changes and feature support. The Claude Opus 5.6 page also covers behavior differences, and the Claude Fable 5.2 page also covers pricing. Developers moving existing code to either model should check the migration guides for that model's breaking changes first.